Narrowing the Claude Platform Compliance API Activity Feed to the occasions when Anthropic preserved content takes one query parameter. The curl call below issues a GET, supplies a Compliance Access Key in `x-api-key`, sets the version header to `2026-10-21`, and passes a limit of 50. It mirrors the Access Transparency query for `anthropic_access` events, and the parameter that selects preservation is `activity_types[]=cmek_preserve`.

```bash
curl --fail-with-body -sS -G \
  "https://api.anthropic.com/v1/compliance/activities" \
  --data-urlencode "activity_types[]=cmek_preserve" \
  --data-urlencode "limit=50" \
  -H "x-api-key: $ANTHROPIC_COMPLIANCE_ACCESS_KEY" \
  -H "anthropic-version: 2026-10-21"
```